The Preferred browser setting in Claude Cowork picks between the built-in browser and Claude in Chrome when a Team or Enterprise organization has both on. If the preferred one is unavailable when a task needs a browser, Claude's response depends on the request. For a general request to use a browser, Claude tells the user the preferred browser is offline and continues with the other one. For a request that named a specific browser, Claude says it is unavailable and asks before using the other one.